# Worked Example: A Transaction Comparables Slide

The content mapping reference (`slide-templates.md`) in the Pitch Agent's pitch-deck skill, part of Anthropic's `anthropics/financial-services` repository, says a transaction comparables slide typically has four parts: a transaction table (date, target, acquirer, deal value), valuation multiples (EV/Revenue and EV/EBITDA, where EV is enterprise value), summary statistics, and an implied valuation for the subject company. The figures below are invented for practice.

**Multiples.** The reference wants multiples calculated from the transaction data as EV ÷ metric, not just copied.

| Deal | EV | Revenue | EBITDA | EV/Revenue | EV/EBITDA |
|---|---|---|---|---|---|
| X | 500 | 100 | 50 | 5.0x | 10.0x |
| Y | 900 | 150 | 75 | 6.0x | 12.0x |
| Z | 1,200 | 120 | 60 | 10.0x | 20.0x |

**Summary statistics.** Mean, median, high and low are calculated across all transactions in the table. For EV/EBITDA they are 14.0x, 12.0x, 20.0x and 10.0x. For EV/Revenue they are 7.0x, 6.0x, 10.0x and 5.0x.

**Implied valuation.** This figure comes from applying the multiples to the subject company's own metrics. If the subject has EBITDA of 40 and the analyst chooses the median multiple, the result is 40 × 12.0 = 480. The reference says the implied valuation should be clearly labeled as illustrative.

**Checks.** The skill's Mapping Verification Checklist then applies. Under Data Accuracy, figures must match the original source documents exactly, years and periods must be correct, company names must be spelled correctly, and calculated values (consensus, projections, multiples) must be verified. Under Data Completeness, every template placeholder needs mapped data, all citations are recorded for footnotes, and no [bracket] placeholders remain unmapped.